Because the Zoho Books connector lacks a report endpoint, a Zoho Books close takes its P&L from an export and uses invoices, expenses and purchase orders as the register. A Xero close reads bills, invoices and the bank-transaction queue, and the packet states that scope. A QuickBooks close reads the transaction list, every income and expense line. Alongside the register, the target month's Profit & Loss report is pulled, covering revenue, COGS, gross margin, operating expenses and net income. All of this is Step 2 of month-end-prep, a skill in Anthropic's small-business plugin.